Moving from a June 2024 model ID to its October 2024 sibling does not rescue an application when both were retired on the same day. That is the situation with `claude-3-5-sonnet-20240620` and `claude-3-5-sonnet-20241022`, which left the Claude API and other Anthropic-operated platforms on October 28, 2025 under a deprecation announced on August 13, 2025. Requests to either one fail. Both are Claude Sonnet 3.5 models, and the recommended way forward from each is `claude-sonnet-5-5`.